A tool result in the Claude API's beta Messages endpoint can point to a tool by its name as part of the result's content. The name goes in `tool_name`, which allows letters, digits, underscores and hyphens, at least 1 and at most 256 characters (`^[a-zA-Z0-9_-]{1,256}$`). The block that carries it has `type: "tool_reference"`, may include `cache_control`, and is called `BetaToolReferenceBlockParam`.

```json
{
  "type": "tool_result",
  "tool_use_id": "call_02",
  "content": [{"type": "tool_reference", "tool_name": "lookup_order"}]
}
```